Looking up one certificate registered on an MCP tunnel, when its ID is already known, is the job of the Claude Admin API endpoint named Get Tunnel Certificate. Anyone relying on it should plan to move, because Anthropic has marked it deprecated and will remove it once a migration window ends. A new integration belongs on `/v1/tunnels` on the Claude API rather than on this older Admin API route.